**Q: A customer is asking about a purchase, and I only have our shop's own reference number, not the Pine Labs one. Can Claude still find it?**

It can if you have connected Pine Labs Payments Assistant, the Claude marketplace plugin for Pine Labs merchant accounts. The plugin finds an order either by its Pine Labs order ID or by your own merchant reference, so the number you have is enough. There are two other ways to look things up: you can pull orders and refunds over a date range, or search for a transaction by its ID. These lookups show the full status and the payment-method breakdown.